**I figured the QA summary from the ai-tool-handoff skill is mostly counts and percentages, so I can forward it to anyone on the wider deal team. Any reason not to?**

There is one, and the skill warns about it directly. In the corporate-legal plugin of Anthropic's claude-for-legal repository, the ai-tool-handoff skill states that its QA summary is derived from VDR (virtual data room) documents that are privileged, confidential, or both. The summary therefore inherits the privilege and confidentiality status of those documents. The skill cautions that "distribution beyond the privilege circle can waive privilege," and it says to store the summary with the matter's privileged files.